**Making `claude` available in a new terminal, or opting out**

For the `claude` command to run in a freshly opened terminal, the January 6, 2027 release of Claude Code, version 2.1.361, had its install command put the folder `~/.local/share/claude/bin` on `PATH`. That edit is made by `claude install` on macOS, Windows and Linux alike. Someone who manages `PATH` by hand and does not want the entry added can prevent it with `CLAUDE_CODE_INSTALL_SKIP_PATH`, set to `1`.